The Claude for Law School Clinics README tells clinics to confirm their client consent and disclosure practices for AI-assisted work before using the Anthropic plugin on real client matters. It points to ABA Formal Opinion 512 (2024), the state bar's AI guidance if any exists, and Model Rules 1.1, 1.4, 1.6 and 5.3. A clinic should decide whether and how it discloses AI use to clients, and document that decision.